**I thought Claude only ever left line-by-line comments. Is there any reason to check the Conversation tab after a Code Review?**

There is. Claude Code's Code Review doesn't post every finding as an inline comment on the diff, and the pull request's **Conversation** tab in GitHub holds two other kinds. One is a comment from Claude on a whole file. The other is an **Additional findings** heading inside the body of Claude's review.

So when the **Claude Code Review** check run's title reports issues that you can't see inline, look in **Conversation** for both. The severity table under **Checks** > **Claude Code Review** and the annotations in **Files changed** are the other places findings show up.